**The `is over the 4194304-byte limit` rejection**

A Claude Code mod sees a rejection ending `is over the 4194304-byte limit` when a response's `Content-Length` header declares more than 4 MiB. Without such a declaration, an oversized body is cut: only its first 4 MiB reach `text`, and the remainder goes unread. Some cases bypass the header check. From v2.1.296, that includes a call whose final request after redirects is a `HEAD`, and from v2.1.299, responses with status 204, 205, or 304. This behavior belongs to the mods API method `$.http.fetch`.